**Three styles of declaration, compared**

An organization with services in several languages will see the Claude API bash tool declared in three ways. All of them enable the same Anthropic-defined tool, identified by `type` and `name` alone. Its input schema is built into the model and cannot be modified, so none of the forms carries an `input_schema`.

The first style is the plain object, used in Python, TypeScript, Ruby and cURL:

```json
{"type": "bash_20250124", "name": "bash"}
```

The second is a dedicated class. Java, C# and PHP share the name `ToolBash20250124` but construct it differently:

```java
// Java, from com.anthropic.models.messages
.addTool(ToolBash20250124.builder().build())
```

```csharp
// C#, from Anthropic.Models.Messages
Tools = [new ToolBash20250124()]
```

```php
// PHP
tools: [new \Anthropic\Messages\ToolBash20250124()]
```

Java goes through a builder, while C# and PHP instantiate the class with `new`.

The third style belongs to Go, where a parameter struct sits inside a union:

```go
anthropic.ToolUnionParam{OfBashTool20250124: &anthropic.ToolBash20250124Param{}}
```

The date suffix in each typed name matches the one in the tool's `type`. The text editor tool, whose `type` is `text_editor_20250728`, shows the same correspondence: Java offers a typed builder called `ToolTextEditor20250728` in `com.anthropic.models.messages`. Other statically typed SDKs name their text editor class on the same pattern, so check each SDK for the exact class.

One shortcut fails in every language. Defining a custom tool and calling it `"bash"` produces a user-defined tool, which lacks the built-in bash behavior despite its name.